**Why Claude Tag went silent in a thread with no `!mute` typed**

A Slack thread can end up muted for Claude Tag even though nobody typed the `!mute` command. A button does the same job: the thumbs-down under any of Claude's replies. If Claude has gone quiet in a thread right after someone reacted to an answer that way, the thumbs-down selection muted the thread.